Existing sessions keep going, new sessions are unable to reference the environment, and the environment has become read-only: those three effects describe a Claude Managed Agents (beta) environment that has been archived. The operation responsible is ArchiveEnvironment, sent as `POST /v1/environments/{environment_id}/archive`. It is unsuitable as a temporary measure. The API offers no unarchive, so an environment archived by mistake stays in that terminal state.